`https://platform.claude.com/settings/opentelemetry` is the Claude Console's OpenTelemetry settings page, where an admin can revise which workspaces a telemetry destination covers. Coverage is first chosen when the destination is added. To alter it afterward:

1. Make sure the **Workspace** filter shows **All**.
2. Click the destination.
3. Edit its **Workspaces** section.
4. Click **Save**.

A destination is the OTLP endpoint to which the Claude API sends spans.